Marking a workflow run as finished the moment a model or MCP server failure appears would be premature in Claude Managed Agents (beta). The run, which executes a program that the agent wrote, can continue. It stops with `program_error` when the problem causes one of its threads to fail and the workflow allows that failure to be fatal. The earlier notice of a failed dependency, credentials and billing included, goes to the failing thread's stream as `session.error`.